Midway through a billing cycle, a developer decides that $100 USD of monthly Claude API credits is too little for a growing project. Changing plans brings prorated API credits immediately and $200 USD per billing cycle from then on. If the subscription runs through Google Play, the $200 USD arrives later, though no later than the next renewal. The plan change in question is the upgrade from Claude Max to Claude Ultra.